To record when a member was covered, the fraud-detection skill in anthropics/healthcare stores a timeline made of contiguous coverage spans, one span to a row. A row identifies the member with `bene_id` and bounds the span with `effective_from` and `effective_to`. It also carries `plan_id`, `program`, `enrolled_state` and `term_reason`. The table built from these seven columns is `enrollment`, one of the six tables in the skill's canonical claims schema.